**We only use strict tool use. Do the Sonnet 5.6 schema changes skip us?**

*I read them as being about JSON responses, and we just define tools.*

They reach you too. Both schema changes in Claude Sonnet 5.6 cover strict tool use as well as structured outputs.

The first concerns the request. Most keywords that aren't part of JSON Schema now produce a 400 error, including ones that Claude Sonnet 5.5 accepts. `nullable` is an example, so remove or replace it and keywords like it.

The second concerns the response. In rare cases the output doesn't match your schema, and the response can then carry the stop reason `schema_enforcement_failed`, which Claude Sonnet 5.5 doesn't return. On Amazon Bedrock you get an error in its place. Check the stop reason before you run a strict tool call.